A platform engineer is writing a Linux job runner and must decide which account launches the sandboxed work. The README of Anthropic Sandbox Runtime (srt) says to prefer a non-root caller where there is the choice, and it explains why in terms of Linux capabilities. A command started by a non-root caller holds none at all.

For a root caller the picture differs. Under srt's seccomp isolation layer, the command still holds a full capability set inside the helper's nested user namespace, which is identity-mapped to uid 0. The filesystem policy then rests on the helper's namespaces filter, which refuses calls such as `mount` and `pivot_root`, not on the command's capabilities. The nested namespace's locked mounts refuse the unmount of one deny, but not moving the whole tree aside with `pivot_root`.